A developer runs a recipe website written in PHP and wants Claude to suggest ingredient substitutions. So far, she has been assembling raw HTTP requests by hand, and the glue code keeps growing.

The Anthropic PHP SDK is the library for this job: it gives a PHP application convenient access to the Claude API. Before adding it, she should check the server's interpreter, because the SDK needs PHP 8.1.0 or higher. Installation goes through Composer, and one command brings in both the SDK and Guzzle, the recommended HTTP client:

```bash
composer require "anthropic-ai/sdk" "guzzlehttp/guzzle:^7"
```

The package name is `anthropic-ai/sdk`, and Guzzle is requested with the `^7` version constraint. Pulling Guzzle in at the start also helps if she later streams suggestions to the page, since the SDK sets Guzzle up for streaming without further work.